Thousands of spans scroll past every night on the console of a stock-photo marketplace. A Go job has Claude tag the back catalogue, and its traces bury the few that the team reads, which come from the live search helper. The current workaround is filtering the output with a shell script.

The Anthropic Go SDK can create a client with OpenTelemetry turned off. The client option is `option.WithoutOpenTelemetry()`, and it takes no arguments. Since it is set at client creation, the tagging job gets its own client while the search helper keeps a traced one:

```go
client := anthropic.NewClient(
    option.WithTracerProvider(provider),
)
quietClient := anthropic.NewClient(option.WithoutOpenTelemetry())
```

The nightly job makes its calls through `quietClient`. The search helper continues with `client`, which uses the OpenTelemetry tracer provider held in `provider`.